**Locating a channel under another workspace**

When tracing whether Claude is on in a Slack channel, one possible origin refers to the channel under another workspace. The Anthropic Terraform provider describes it with Slack's own identifiers: a `channel_id` that begins with `C` or `G` and a `workspace_id` that begins with `T`. The `anthropic_beta_claude_tag_slack_channels` data source nests the pair in a read-only `slack` block, and that block belongs to `items.sources.enabled.slack_grid_channel`.

```hcl
output "enabled_grid_level" {
  value = data.anthropic_beta_claude_tag_slack_channels.example.items[0].sources.enabled.slack_grid_channel
}
```